**Q: `git clone --local` fails in a Cowork connected folder, and `rsync -H` throws errors there too. What's the common cause?**

Hard links, meaning several names for the same file. Claude Desktop v7.37095.0 (2026-11-24) changed Cowork's shell commands to refuse new hard links in connected folders. Commands are affected in two ways:

- `ln`, `cp -l` and `git clone --local` fail in those folders.
- `cp -a`, `rsync -H`, `tar x` and a `mv` into one of those folders report an error and bring only one name of each hard-linked file.

The second group deserves care, because some file names will be missing from the destination after the error. The fix is to copy a file instead of linking it:

```bash
cp report.csv report-copy.csv
```